"Building Agents with Claude Opus 4.8: Live Demos with Letta and Browserbase" is an on-demand webinar from Anthropic. It gives an inside look at how two companies, Letta and Browserbase, are using the Claude Opus 4.8 model to power their agentic products. Anthropic describes the session as delivering practical insights from two teams "pushing the frontier of what agents can do."